**How can I tell which workflow runs restarted after raising a Managed Agents budget?**

*We lifted the budget on a paused session. What should we see, and will a run we interrupted earlier start again too?*

Watch for `workflow_run.status_running`. When work resumes after a budget pause, a Claude Managed Agents (beta) session emits one of these events for every workflow run that the budget had paused. That resumption is automatic once the budget is removed or changed to a value above the consumed list cost.

The run you interrupted is a different case. A run paused by an interrupt stays paused, so the budget change doesn't bring it back. What matters is the cause of each pause: the budget or your interrupt.